Where can a developer try a P-384 handshake ahead of the Claude API's certificate change? The test needs a host that uses P-384 and a request made with the identical client, proxy, and TLS configuration used for calls to Claude. A failed handshake, for example one reporting `wrong curve`, points to two possible fixes: switch on TLS 1.3 (the recommended choice) or switch on `secp384r1`, the P-384 curve. The address to request for this test is:

```text
https://code.claude.com/docs
```